**Since Agent Skills are mostly markdown instructions rather than real code, I figured version control was overkill. Am I wrong?**

Yes, Skill directories should be stored in Git. Doing so gives you three things: a history of what changed, code review through pull requests, and the ability to roll back. Those matter for instructions as much as for scripts, and a Skill can bundle scripts alongside its markdown.

The fit takes little effort. An Agent Skill is a directory that contains `SKILL.md` plus any bundled files, so it maps naturally to a Git-tracked folder. A Skill named `formatting-sales-reports` becomes one folder in the repository, and an edit to its `SKILL.md` arrives as a pull request that a reviewer can read.